Carta Healthcare implemented Anthropic models via Amazon Bedrock. Andrew Crowder, the company's VP of Engineering, said on Anthropic's healthcare solutions page that this implementation "has allowed for rapid and secure deployment of the newest models." He added that it unlocks Carta Healthcare's hybrid intelligence AI system, which he described as turning into a complete re-invention of understanding a patient's medical record for clinical data abstraction.